**I'm building a model picker that displays specs beside each name. Scrape the Claude Sonnet 5 spec page, or is there something cleaner?**

Skip the scraper and use the Models API. It is the part of Claude Platform that lets you query a model's limits and capabilities programmatically, and it covers Claude Sonnet 5, whose ID on the Claude API is `claude-sonnet-5`. Your picker can then draw its information from an API call instead of parsing a web page. For a sanity check while you build, Claude Sonnet 5's published limits are a 1M-token context window and 128K max output tokens on the synchronous Messages API.